Growth plans at a hotel concierge chatbot call for a Claude workspace per property and a separate Google Cloud Storage bucket per brand. The developer expects an error to appear if the design ever gets too big, and intends to deal with it then.

No such error appears in the Claude Console. Enterprise Frontier Safeguards (EFS, in beta) lets a workspace keep its Sealed Safety Data in a customer-owned bucket, and Anthropic limits both the number of buckets and the number of workspaces. Past either limit, data doesn't arrive in the bucket and the Console reports nothing.

Anyone who wants more than one bucket or many workspaces should talk to their Anthropic account team before selecting a bucket in the Console or attaching one through the Admin API. For the hotel rollout, that conversation comes before the first property is linked.